The **Marketplaces** tab of the `/plugins` dialog in the Claude Code VS Code extension adds, updates, and removes plugin marketplaces. Enter a GitHub repository, URL, or local path to add one. The refresh icon updates a marketplace's plugin list, and the trash icon removes the marketplace. Check the installed plugins named in the prompt before confirming, because removal can uninstall them.